Claude for K-12 is a collection on Claude Academy. It gathers courses, guides, and classroom workflows for three groups of people: K-12 teachers, coaches, and district teams. The stated aim of the collection is to support the craft behind great teaching. Its "Start here" list includes two AI Fluency courses for pK–12 educators and a tutorial called "Claude for Teachers in action."